**If I leave effort unset, every Claude model runs at `high`, right? I've been assuming my Haiku-versus-Sonnet comparison is at equal effort.**

That assumption doesn't hold, because the default effort depends on the model. Effort is the setting, with levels such as `low`, `medium`, and `high`, that trades cost against quality. In Anthropic's defect-search benchmark on Claude Managed Agents, Claude Sonnet 5.5 ran at its default of `high`, while Claude Haiku 5.5 ran at its default of `medium`.

A comparison of those two models at their defaults therefore changes two things together: the model and the effort level. The benchmark's results for them alone, F1 0.760 for Sonnet 5.5 and 0.577 for Haiku 5.5, reflect those different defaults.